`CLAUDE_CODE_DISABLE_NONESSENTIAL_TRAFFIC`, when set in a session's environment on a Claude Code self-hosted runner, stops Claude Code from providing its built-in `gh`. The built-in `gh` is the `gh api`-only substitute that v2.1.287 or later can offer on runners that use Anthropic-managed git and have no GitHub CLI in the image. With the variable set, such a session has no `gh` at all. Self-hosted environments are in public beta on Team and Enterprise plans.